`updatedAgent.version()` reports the new version of a Claude Managed Agents agent after an update in the Java SDK. The variable `updatedAgent` holds what the beta call `client.beta().agents().update(...)` hands back, which is the updated agent object itself. An update that changes the agent creates a new version, so this accessor is where that version is read.

```java
var updatedAgent = client.beta().agents().update(agent.id(), AgentUpdateParams.builder()
    .version(agent.version())
    .system("You are a helpful coding agent. Always write tests.")
    .build());
System.out.println("New version: " + updatedAgent.version());
```